Claude Marketplace received a new group of partner agents and products on November 4, 2026, according to an announcement that Anthropic published that day. The additions fall into four areas: security, developer infrastructure, creative work and productivity. As of that announcement, the marketplace, where teams find partner tools and services for use with Claude, held over 25 partner agents and products.